**`extra_auth_params` and `groups_claim`**

`extra_auth_params` and `groups_claim` are two keys in the `oidc` section of the Claude apps gateway's `gateway.yaml` whose values depend on the identity provider (IdP). For Google, the example configuration sets `extra_auth_params` to `{ access_type: offline, prompt: consent }`. For Entra app roles, `groups_claim` takes the value `roles` instead of `groups`. Each applies to its own provider, so uncomment only the line that matches yours.

```yaml
oidc:
  # extra_auth_params: { access_type: offline, prompt: consent }  # Google
  # groups_claim: roles                                           # Entra app roles
```